The Zoom Phone preflight runbook in the partner-built Zoom plugin for Claude covers authorization failures in its fast decision tree, the step that maps symptoms to causes. One entry reads, "OAuth works but API fails with 401/403 -> scope mismatch or stale authorization." In other words, when the OAuth flow succeeds yet Zoom Phone API calls return 401 or 403, the runbook suspects the app's scopes or an out-of-date authorization.